Priya has just taken over administration of her design agency's Claude organization and wants to know which membership chores she can script instead of doing by hand. The Claude platform's beta organization Users API gives her five endpoints, all under `/v1/organizations/users`:

```
GET    /v1/organizations/users                      List Users
GET    /v1/organizations/users/{user_id}            Get User
POST   /v1/organizations/users/{user_id}            Update User
DELETE /v1/organizations/users/{user_id}            Remove User
POST   /v1/organizations/users/{user_id}/sign_out   Sign Out User
```

List Users returns the organization's members, and Get User retrieves a single member by user ID. Update User changes a member's organization role. Remove User takes a member out of the organization, while Sign Out User signs a member out of Claude everywhere and leaves their membership in place. Four of the five endpoints take a `user_id` in the path; only List Users does not.